A missing connect button on a Claude connector's page has a specific cause on Team and Enterprise plans: the connector hasn't been added for the member's organization. A connector links Claude to an outside service such as an issue tracker, and on these plans adding it for the organization is an Owner's job. Until that happens, the member sees one of two things where the button would be: a note to ask an organization Owner, or **Request**.